**Getting a line break out of the box**

Someone using Warp, WezTerm, iTerm2, Kitty, or Ghostty can add a line break to a Claude Code prompt without configuring anything, and so can a user of Windows Terminal at version 1.25 or newer. The key combination is Shift+Enter, which starts a new line where Enter alone would submit. Running the Claude Code CLI within tmux changes this, as tmux has to be configured as well before Shift+Enter produces the newline.